`platform_vault_credential_created`, `platform_vault_credential_archived` and `platform_vault_credential_deleted` are activity types in the Compliance API feed, `GET /v1/compliance/activities`. They concern credentials in vaults, the workspace-scoped containers on the Claude API platform that store what agents use to access external tools. The first means that a credential was added to a vault, the second that a credential was archived, and the third that a credential was permanently deleted.